Darnell maintains nightly data jobs. His Anthropic access tokens are configured to last an hour, yet one job's token expired after ten minutes, and he wants to know why.

The `anthropic_federation_rule` data source in the Anthropic Terraform provider (public beta) exposes `token_lifetime_seconds`, the lifetime in seconds of access tokens minted via a federation rule, which binds an external OIDC identity to Anthropic. Minted tokens are capped by this formula, where the assertion is the external token presented for exchange:

```
max(60, min(this value, 2 × remaining assertion validity))
```

With the value at 3600 and an assertion that has 300 seconds left, the cap is min(3600, 600), or 600 seconds, which matches what Darnell saw. An assertion with 20 seconds left gives min(3600, 40), which the outer `max` raises to 60 seconds. The full 3600 requires at least 1800 seconds of remaining validity.